Claude Tag, Anthropic's beta Slack teammate, learned Tennr's ops conventions in the channel where it maintained the company's offer portal, according to Anthropic's September 2026 article. The team taught it an emoji status legend and a ticket format with numbered tickets, requester, commit link, screenshots, and a live test link. Recruiters filed requests in natural language, sometimes just a screenshot, and got production changes back within the hour. "Claude Tag is what makes internal tooling viable at all," said Abe Griffiths, Tennr's VP of Business Operations and Strategy.